Memory store references of the form `{"type": "memory_store", "memory_store_id": "..."}` appear twice in the sample dream from the Claude API's beta List Dreams endpoint (`GET /v1/dreams`): once in the `inputs` array and once in the `outputs` array. Token counts, namely `input_tokens`, `output_tokens`, `cache_creation_input_tokens` and `cache_read_input_tokens`, are grouped under `usage`. The object `{"type": "create_new"}` is the example's value for `output_behavior`.